Anthropic's announcement of Claude via AWS AI Factories, the offering that runs Claude in an enterprise's own data center on a dedicated deployment built and operated by AWS, included a disclosure about the relationship between Anthropic and Amazon. A footnote attached to the description of the deployment reads: "Amazon is an investor in Anthropic."